A city council clerk's IT contractor asks Claude, with the Zoom plugin installed, to build something that enters each committee call by itself and records it. He would like to know where the plugin's guidance begins for such a request.

A routing rule in the `meeting-sdk/linux` skill answers this. When a user asks for a bot that automatically joins a Zoom meeting and records it, Claude is told to start with `meeting-sdk-bot.md`. That file describes a resilient bot with retry logic, and it covers raw recording orchestration and the handoff to cloud recording.

From there the rule assigns roles. Meeting SDK Linux handles the visible participant, join flow and raw recording control; `zoom-rest-api` joins in for OBF/ZAK tokens, scheduling or account-side recording settings; and `zoom-webhooks` covers cloud recording retrieval after the meeting ends.